A veterinary-practice scheduling company prototyped its booking agent directly on the Claude API, where old calendar lookups get cleared automatically as chats grow. Production may run on Microsoft Foundry or Google Cloud, and the team fears having to rebuild the clearing by hand.

The feature in use is context editing, which covers tool result clearing (`clear_tool_uses_20250919`) and thinking block clearing (`clear_thinking_20251015`). It is available on these platforms:

- Claude API
- Amazon Bedrock, including bedrock-runtime
- Claude Platform on AWS
- Claude Models on Google Cloud (Anthropic managed)
- Claude Models on Google Cloud (Google managed)
- Microsoft Foundry

Both of the team's candidates are on the list, so the choice of host doesn't rule the feature out. Its status is beta on every one of these platforms, and the beta header is `context-management-2025-06-27`.